To build the set of event IDs that a reconnecting client should skip, Go code for Claude Managed Agents opens the session's stream, defers closing it, and then walks the history into a map with empty-struct values. An iteration failure is caught by checking `Err()` after the loop. The calls, both under `client.Beta.Sessions.Events`, are `StreamEvents` with `anthropic.BetaSessionEventStreamParams{}` and `ListAutoPaging` with `anthropic.BetaSessionEventListParams{}`.

```go
stream := client.Beta.Sessions.Events.StreamEvents(ctx, session.ID, anthropic.BetaSessionEventStreamParams{})
defer stream.Close()

seen := map[string]struct{}{}
history := client.Beta.Sessions.Events.ListAutoPaging(ctx, session.ID, anthropic.BetaSessionEventListParams{})
for history.Next() {
    seen[history.Current().ID] = struct{}{}
}
if err := history.Err(); err != nil {
    panic(err)
}
```